**Can I define a Claude Managed Agents outcome with only a description and skip the rubric? If not, what format does it need?**

The rubric can't be skipped: it is required whenever you define an outcome in Claude Managed Agents (beta, header `managed-agents-2026-04-01`). An outcome states the end result a session should reach, and the rubric is what the automatically provisioned grader evaluates the artifact against.

As for format, a rubric is a markdown document that describes per-criterion scoring. Headed sections with bullet-point criteria are one way to lay it out, as in this rubric for a discounted cash flow (DCF) spreadsheet:

```markdown
# DCF Model Rubric

## Revenue Projections
- Uses historical revenue data from the last 5 fiscal years
- Projects revenue for at least 5 years forward

## Output Quality
- All figures are in a single .xlsx file with clearly labeled sheets
```